**Q: Our internal systems handle employee traffic fine, so they should handle an agent without any trouble. Am I missing something?**

Yes, two things, according to Anthropic's article "Don't let infrastructure slow down your agent build."

The first is access. Without API access to a system, the agent has no tool to call in a production environment. Exposing that access is the system owner's work, and it can take months depending on the organization.

The second is capacity, which in Anthropic's experience is frequently overlooked. Most internal systems are built for humans and haven't been exposed via APIs. The servers are rate limited, so a person clicking is usually fine, but the limit isn't set to support multiple concurrent agent tool calls.